JetBrains' internal benchmarks reported 53%+ task completion success with Claude, which the company uses in Amazon Bedrock for its development tools and its Junie coding agent. Anthropic's JetBrains case study said that this result placed it among top-tier AI coding agents. The figure is JetBrains' own measurement, and the case study gives no Claude model version for it.